**Q: The Research Desk env file wants EDGAR_IDENTITY right next to my API key. I take it that's a secret SEC credential?**

It is not a secret. In the Research Desk workshop app from anthropics/cwc-workshops, `EDGAR_IDENTITY` is the contact string the SEC requires on automated requests. The desk needs one because its agents read SEC filings with the `edgartools` library.

You set it in `.env.local` alongside `ANTHROPIC_API_KEY`, but the two are treated differently. The Anthropic credential is resolved by the server, and the browser never handles a key. `EDGAR_IDENTITY` is baked into the agents' instructions at provision time, the one-time **Setup → Provision the desk** step.